`authorization` and `x-api-key` are examples of the authentication-related headers that the Anthropic TypeScript SDK redacts in its logs. The redaction applies to some headers of that kind. It doesn't guarantee clean output overall, since sensitive data in request and response bodies might still be visible. This is relevant at the `'debug'` log level, where the SDK logs HTTP headers and most bodies.